A freelancer who builds chat features for a tailoring studio and a climbing gym keeps several logins in the `ant` CLI, Claude Platform's command-line tool. After a short organization admin session, he can never recall which login he had been using beforehand.

The answer is available before he starts. `ant profile list` marks the active profile with `*`, and he notes that name ahead of the `org:admin` login for the Admin API. When the work is done, he drops the token and switches back:

```bash
ant profile list   # note the profile marked *
# ... org:admin login and admin work ...
unset ANTHROPIC_AUTH_TOKEN
ant profile activate <the profile marked before the login>
```

Two cases need a different target. If no profile carried the mark, or if `admin` itself was the marked one, he activates some other profile. If he unset `ANTHROPIC_BASE_URL` for the session, he sets it again or closes the shell.